**Telling Claude what not to do in design prompts**

Telling Claude what not to do is a prompting technique for design work. The prompt names the choices to exclude, for example "avoid generic corporate blue" or "don't use default typography." Because Claude can sometimes opt for standard fonts and default colors, ruling them out explicitly steers a webpage's design away from those defaults and toward more varied results.